A developer maintains a Claude-powered assistant that sorts a landlord's maintenance requests. Each evening she reads the failed cases, edits the prompt, reruns everything and reports a higher score. She cannot tell whether the assistant improved or merely learned those cases.

Claude's `claude-api` skill has a hill-climbing workflow, started with `/claude-api hillclimb`, that improves an app against a fixed eval in rounds. Its default remedy is a train/test split. Train is the set whose transcripts are read each round by the analyzer, the step that studies failures and proposes changes. Test is everything else. Both sets are scored every round, but the analyzer never opens test. The test score picks the winning round and serves as the headline number. The analyzer fixes the cases it sees by design, so only unread cases give her a trustworthy score.